Home Screen widgets from Claude were announced in the Claude changelog on December 14, 2026. The entry, titled "Ask Claude for a Home Screen widget," said that people using the Claude app for iPhone, iPad, and Android could now ask Claude for a personal widget for their Home Screen. The feature was announced as a beta on Pro, Max, and Ultra plans, and the changelog listed it under the Mobile surface for individual accounts.